**Q: My mom mentioned some bird feeder months ago and I can't remember which one. Can Claude dig through my texts and notes for it?**

Yes, if you use Claude for Desktop on a Mac. Install two extensions there: Read and Write Apple Notes, and Read and Send iMessages. With them added, Claude can search your notes and your messages for gift hints you've forgotten, including the moment your mom said she wanted a specific bird feeder.

A prompt along these lines works: "Search through my notes and messages from the last few months. I think my mom mentioned a bird feeder she wanted. Pull out anything that looks like a gift hint." The same search could turn up your son's text about a new album he loves.